The pulse day record contract in Anthropic's claude-for-manufacturing plugin defines the daily per-site record that `morning-plant-pulse` writes. Its worked YAML example uses sample data for two days at a site called Fairview: a complete day, 2026-08-30, and a day whose downtime export did not land, 2026-08-31. The second record is flagged incomplete, names the missing export in `gaps`, and uses null rather than 0 for what could not be computed:

```yaml
data_complete: false
gaps: ["downtime export did not land; availability, OEE and downtime not computed"]
oee: null
availability: null
performance: null
downtime_by_reason: null
downtime_minutes_total: null
uncoded_share: null
loss_usd: { scrap: 380.00, downtime: null, currency: USD }
```